**Q: Could someone show me a whole MCP tool in Python that sends both log messages and progress updates? I'm unsure where the calls go.**

The calls go between the steps of the work. With the Python SDK for the Model Context Protocol (MCP), write the tool as an async function, add a `context: Context` parameter, and await `context.info()` for logs and `context.report_progress()` for progress:

```python
@mcp.tool(name="research", description="Research a given topic")
async def research(
    topic: str = Field(description="Topic to research"),
    *,
    context: Context
):
    await context.info("About to do research...")
    await context.report_progress(20, 100)
    sources = await do_research(topic)

    await context.info("Writing report...")
    await context.report_progress(70, 100)
    results = await generate_report(sources)

    return results
```

Here `do_research` and `generate_report` stand for the slow work. Each one is preceded by a log message and a progress update, so the client hears about a stage as it begins.